`pip install --upgrade "anthropic>=1,<2"` upgrades the Anthropic Python SDK from a `0.x` release to v1. The version range accepts any 1.x release of the `anthropic` package and excludes version 2, whose upgrade is covered by a separate migration guide in the Claude API docs. Version 1 needs Python 3.10 or later and includes breaking changes, such as the move of the HTTP layer from `httpx` to `httpx2`, so existing code may need edits after the install.

```sh
pip install --upgrade "anthropic>=1,<2"
```